**The Compliance page loads in Claude Console, but there's no Compliance API section on it. Bug?**

Probably not. For a Claude Console organization on the Claude API, the **Compliance** page can lack the **Compliance API** section or show a page-not-found error. Check two things:

1. You have the admin role.
2. Your organization has no parent organization.

The second check matters because a Console organization linked to a parent, without Enterprise Frontier Safeguards (EFS), has nothing to turn on in Claude Console.

If you are an admin and there is no parent, your organization might not be eligible for self-service enablement of the Compliance API. Contact your account team or Anthropic support at `https://support.claude.com`.